**Q: I like Opus for thinking through a design but it eats my quota. Can Claude Code use it only for the planning part and something cheaper for the edits?**

Yes, that pattern is built into Claude Code:

```
/model opusplan
```

With `opusplan`, Claude Code uses Opus while planning and Sonnet for execution. The split works because writing the plan is the highest-value use of Opus, the step where its deeper reasoning pays off. After a good plan exists, carrying it out is mostly mechanical, and Sonnet handles that at a fraction of the cost.

Exact model names, versions and availability change over time, so run `/model` to see which models your account has.